After creating the OAuth app in the Claude Console, a connector developer turns to their own authorization server. That server needs a Claude button, and it needs to handle the request that Claude sends to it. Once both changes are in place, the flow gets a trial run on a test server. In the setup for the signing in with Claude beta, this step is called writing the sign-in code.